**Testing for citations in agent output: my assertion will never pass?**

*I'm writing an integration test for Claude Managed Agents. The tool returns `search_result` blocks with `citations.enabled` set to `true`, and the test checks that the `agent.message` event has a citation. A reviewer says it's wrong.*

Your reviewer is right. In Managed Agents, `agent.message` events don't include citations, whatever you set on the search results, so remove that assertion and any application logic that depends on it. Leave the input alone: each `search_result` block must still include `citations`, with `enabled` set to `true`.

The behavior you had in mind belongs to the Messages API. With citations enabled there, the response's text blocks that draw on a search result carry citations with the source and title you provided.